**Any side effects of attaching a CMEK key, beyond the encryption itself? Asking before I do it on Claude Platform.**

Yes, one that is easy to miss: on Claude Platform, attaching a customer-managed encryption key (CMEK) locks the workspace's data retention setting. Get that setting to the value you want beforehand, since the attachment can't be reversed and the key can't be removed or replaced afterward. Note the scope of the encryption too. What your key protects is the data written after the key takes effect, so the moment it takes effect is the starting point for coverage.